Oksana built six custom tools into an in-process MCP (Model Context Protocol) server with `createSdkMcpServer()` in the TypeScript Claude Agent SDK. Claude uses five of them, and the sixth appears not to exist.

An input schema is a likely cause. In the TypeScript SDK, when a tool's input schema can't be converted to JSON Schema, the server leaves that tool out when it lists its tools, and the SDK emits a warning at that point. Under Node.js it arrives as a process warning with code `CLAUDE_SDK_MCP_TOOL_SCHEMA_UNCONVERTIBLE`.

She looks for that code among her process warnings and then fixes the input schema of the tool it names. The version matters: before TypeScript Agent SDK v0.3.286, one unconvertible schema made the server's entire tool listing fail with no such warning, so none of its tools reached Claude.